Ahead of a launch review, the product lead at a freight-tracking company asks how stable the planned "let shippers pay for their own AI usage" flow will be. The engineers have written the integration plan as though the interfaces were final.

The plan relies on Linked billing, where customers pay for a product's Claude usage through their own Claude organization, and that feature uses Claude Platform OAuth. Claude Platform OAuth is a Beta Service. It is prerelease software, provided under the company's agreement with Anthropic, such as the Commercial Terms of Service, and under the Service Specific Terms.

Two points belong in the review. Endpoints, parameters, and behavior can change while the beta lasts, so the team should expect that it may have to revise its code. Anthropic also warns that Claude Platform OAuth might not be suitable for production use.